**Claude Agent SDK (TypeScript): setting up a new project**

The TypeScript Claude Agent SDK is set up in a new project with four commands:

```bash
npm init -y
npm pkg set type=module
npm install @anthropic-ai/claude-agent-sdk
npm install --save-dev tsx
```

The second command sets `"type": "module"` in `package.json`, which lets the agent script use top-level `await`. The third installs the SDK, and the fourth adds tsx, a tool that runs TypeScript files directly. npm prints `added N packages` when an install succeeds.